**Picking the Cloud Run ingress setting for a load-balanced Claude apps gateway**

Placing a load balancer before Claude apps gateway doesn't call for wider Cloud Run ingress, provided the balancer is an internal Application Load Balancer with an internal DNS name and certificate, and `listen.public_url` names that host. External Application Load Balancers have public addresses, which fail the private-network check at `/login`, so admitting them through `internal-and-cloud-load-balancing` gains nothing. The setting that covers this topology is `--ingress=internal`.